**`rules-engine` / Orchestrator in the KYC Screener template**

The `rules-engine` / Orchestrator tier is one of three isolation tiers in the KYC Screener managed-agent template, found in Anthropic's `anthropics/financial-services` repository. It does not touch onboarding documents, which the template treats as untrusted. Four tools are available to it: `Read`, `Grep`, `Glob` and `Agent`. It also has one connector, the screening connector, which is read-only.